`ignore_changes = [input]` on `terraform_data.first_external_id` makes the Enterprise Frontier Safeguards (EFS) Terraform file for a customer-held S3 bucket remember its first ids. The resource creates nothing in AWS; it keeps `local.external_id` in Terraform state, and the bucket policy checks later applies against it.

```hcl
resource "terraform_data" "first_external_id" {
  depends_on = [aws_s3_bucket.retention]

  input = local.external_id
  lifecycle {
    ignore_changes = [input]
  }
}
```

New ids passed with `-var` plus `"-replace=terraform_data.first_external_id"` override the check. That changes the role names, so Anthropic loses access to the bucket once "Test setup" has passed in the Claude Console.